Three requests reach a research operations lead on the same morning. One analyst wants a full quarterly write-up on a long-followed bank, another wants a quick take on a software firm, and a third wants a report on a miner the team has never covered. Which tool fits which?

Only the first suits the earnings-analysis skill from the earnings-reviewer agent plugin in Anthropic's GitHub repository anthropics/financial-services. That skill is meant for requests for an "earnings update", "quarterly update", "earnings analysis", "Q1/Q2/Q3/Q4 results" or a post-earnings report.

It also lists three cases in which it should not be used. A request for an "initiation report" calls for a different skill. A "flash note" or "quick take" is a different format, which rules out the software request. A company that is not already covered needs an initiation first, which rules out the miner.